`beta()` on the client and `.addBeta()` on the message parameters builder work together to call a beta feature in the Anthropic Java SDK. The first gives access to most beta Claude API features; the second attaches the beta header of the specific feature. Beta features come out ahead of general release to collect early feedback and test new functionality. With context editing's header as the example:

```java
BetaMessage message = client.beta().messages().create(
    MessageCreateParams.builder()
        .model(Model.CLAUDE_OPUS_5_6)
        .maxTokens(1024L)
        .addBeta(AnthropicBeta.CONTEXT_MANAGEMENT_2025_06_27)
        .addUserMessage("Hello, Claude")
        .build());
```

Here `MessageCreateParams` comes from `com.anthropic.models.beta.messages`.